A developer looking for Claude Enterprise spend limit calls in an SDK follows the path beta, organization, spend limits. Property access is used in Python (`client.beta.organization.spend_limits`), TypeScript (`client.beta.organization.spendLimits`), PHP (`$client->beta->organization->spendLimits`), and C# and Go (`client.Beta.Organization.SpendLimits`). Method calls are used in Java (`client.beta().organization().spendLimits()`) and Rust (`client.beta().organization().spend_limits()`). Shell users type `ant beta:organization:spend-limits` with the `ant` CLI. All of these lead to the endpoints of the Spend Limits API.